How much faster will a coastal-conservation nonprofit's agent get once it can see a clock? Its developer has to put an estimate in a planning note, and the agent handles both long research briefs and hard technical questions.

No single number applies. Anthropic measured two changes together: telling the agent that time matters and showing it the elapsed time on every request. For a single Claude Opus 5.5 agent at `medium` effort, the typical (median) DRACO research task took 47% less time and cost 60% less, and the average score was 4.1 points lower. The typical task took only 14% less time on the HLE benchmark and 7% less on an internal physics set, where the score fell 3.0 points.

Lowering the effort level to `low` saved more time and cost than these changes did, and lost more score. The nonprofit should measure its own tasks.